**Q: I've used remote MCP servers in Claude for a while, but now I need it to work directly with my own machine. Should I be looking at a different kind of server?**

Yes. For direct system access, connect Claude Desktop to a local MCP server. Both kinds use the Model Context Protocol (MCP) and function similarly, but they differ in where they are hosted. A local server is on your own machine and has to be installed and configured on each device. A remote server is hosted on the internet and is available from any MCP client with an internet connection. Remote servers suit web-based AI applications and services that require server-side processing or authentication, while your case calls for a local server with Claude Desktop.